**How Cresta Conductor came about: a timeline**

Conductor is an agent from the customer experience (CX) company Cresta that helps developers build and improve other agents. Only the first and last entries below carry dates.

**2017.** Cresta is founded.

**An internal tool.** Cresta builds an early version of Conductor using Claude Sonnet and Claude Opus. Its users are internal teams supporting customer deployments. The open question is whether the system can become a product that customers use to build agents directly within Cresta's platform.

**From Claude Code to the Claude Agent SDK.** Renjie Li, Engineering Lead for Cresta Conductor, explained the link between the two: "We used Claude Code internally as a dev tool because it was very effective at the software development aspects of building an agent. The Claude Agent SDK gave us a way to use that same agentic development harness programmatically." Li said Cresta connected that harness to its conversation intelligence, CX expertise, evaluations, and runtime.

**Early results.** In early use cases across Cresta and its partners, initial deployment time falls roughly by half with Conductor, by Cresta's report.

**October 5, 2026.** Anthropic publishes "How Cresta turned CX expertise into an agent builder on the Claude Agent SDK" in its "How startups build with Claude" series. The article lists Ping Wu as Cresta's CEO, gives $270M+ raised and $100M+ ARR (annual recurring revenue), and names United Airlines, CVS Health, and Marriott as organizations Cresta helps.